**Auto mode in Cowork cloud sessions and hook allows**

Auto mode in Cowork cloud sessions was changed in Claude Code 2.1.314 in how it treats hooks. When a hook allows an MCP tool call, that allow now counts as no answer. The decision on the call passes to the classifier or to a permission prompt. The change is described for MCP tool calls in Cowork cloud sessions running auto mode.